**Reading a thread's tokens, cost and web tool counts on Amazon Bedrock**

After archiving a Claude Managed Agents thread on Amazon Bedrock (beta), a developer can see what it consumed. In the sample Archive Session Thread response, token counts are in `input_tokens`, `output_tokens` and `cache_read_input_tokens`, while `cache_creation` splits into `ephemeral_5m_input_tokens` and `ephemeral_1h_input_tokens`. `list_cost` pairs an `amount` string with a `currency`, `server_tool_use` counts `web_search_requests` and `web_fetch_requests`, and `active_seconds` is included too. All of these sit inside the thread's `usage` object, which stays null before the thread's first run.